**Audit procedure for TypeScript and Python services built on the Claude SDK tool runner**

The tool runner is the beta SDK helper that calls the Claude API and executes your tool functions in a loop. Apply these steps to each service that uses it.

**Step 1: record the SDK version.** Compare it with `@anthropic-ai/sdk` 0.121.0 (TypeScript) or `anthropic` 1.1.0 (Python).

**Step 2: if the service uses server-side tools such as web search or code execution, classify it.** These tools can return `stop_reason: "pause_turn"`, an unfinished turn.

- At or above those versions, the runner resumes by itself. Review `max_iterations`, since every resume counts toward it.
- Below them, the runner exits on the pause and presents the unfinished turn as its final message. No error is raised, so an empty error log proves nothing. Move `pause_turn` handling into a manual loop for as long as the service stays on that release.

**Step 3: list the tools with side effects.** Look for sending email, database changes and financial transactions. The runner executes any of them as soon as Claude asks. Each needs input validation, and destructive operations need human approval.

**Step 4: place the approval gate.** The preferred fix is a manual loop that checks approval inline before calling the function. A service that keeps the runner must use its own SDK's method:

- TypeScript: `runner.pushMessages({ role: "assistant", content: message.content }, { role: "user", content: toolResults })` stops the functions only if a `tool_result` is pushed for every call. Pushing the assistant turn alone lets the tools run.
- Python: `runner.append_messages(...)` leaves the function to run. Call `runner.close()`, then `break`; the close is required because the call otherwise stays pending.